Four people in a small design studio want to use the research agent that Jonas wrote with the Claude Agent SDK in Python. It currently runs in his terminal. Everyone is on the office network, and if it goes down Jonas can simply start it again.

Docker, tier 1 in the Claude Cookbook's "Hosting your agent" notebook, fits this. The agent runs as a container on a machine he controls, Docker Compose restarts it, and a bind mount keeps `/data`, where conversations are stored. Jonas operates one Docker host.

This tier suits the dev loop, internal tools, single-tenant apps and cron or batch jobs, provided a manual restart is acceptable and nobody outside the network calls the agent. He should move up, with Modal as tier 2, once someone outside that machine needs a URL or restarting by hand stops being acceptable.